**Post-incident review: duplicate rows and a false gap in Activity Feed ingestion**

A team forwards the Claude Compliance API Activity Feed (`GET /v1/compliance/activities`) to its security information and event management (SIEM) system. Two alerts fired in one week of this illustrative scenario, and both came from wrong assumptions about the feed.

**First alert: the same activity stored twice.** A worker failed partway through a run and retried, and the retry returned activities that the worker had already written. This is expected. The feed should be treated as at-least-once: paginating correctly yields every activity one or more times, and a retry after a partial failure can deliver stored activities again. The team changed its writer to skip any activity whose `id` was already present.

**Second alert: chat messages with no views.** A dashboard flagged an afternoon that had chat messages but zero `claude_chat_viewed` activities. That pattern alone does not indicate missing data. The `claude_*_viewed` activity types follow each app's loading pattern, so activity volume cannot serve as a completeness check. The team removed the alert. It now relies on the paginated traversal, together with the overlap or reconciliation pass that goes with window polling (reading the feed in periods bounded by `created_at.gte` and `created_at.lt`).

**Follow-up: evidence for each run.** An engineer proposed comparing the stored row count with a total from the server. No such total exists, because the list endpoints return neither a `total_count` field nor a checksum. Each run now logs these items to attest that it was complete:

- the cursor it started from and the terminal `last_id`
- how many records it exported
- the run timestamp and the `request-id` of the final page